**I keep seeing "GitLab Orbit" next to Duo Agent Platform. Am I right that Orbit is there to keep the agents tied to our real project information?**

Yes, that matches how GitLab's Claude Marketplace listing describes it. GitLab Duo Agent Platform is the component that lets teams orchestrate Claude-powered AI agents, and GitLab Orbit keeps those agents grounded in three things: your repo data, your dependencies, and the current project context. Grounded means that the agents work from information about your actual project. The purpose the listing gives for this is accuracy: Orbit supplies the grounding "so their actions stay accurate." That accuracy benefit is the claim made in GitLab's listing.